**A thread shows `terminated` while its workflow run is still going. Did something crash?**

Not necessarily: `terminated` is the status of an archived thread. In Claude Managed Agents (beta), the server archives each thread of a workflow run (one execution of an agent-written program) no later than the run's end. It can do so sooner, once the thread returns its result or the run finishes with it.

If the thread is still running or waiting on your client at that point, the server stops it first. An archived thread stays in the thread list, and you don't need to archive a run's threads yourself. To find out whether the work failed, read the thread's events.